# Side by Side: A Repository Session and a Capped Session

Two request bodies for `POST https://api.anthropic.com/v1/sessions` show how much a Claude Managed Agents session (beta `managed-agents-2026-04-01`) can vary. Both assume the agent and environment already exist.

**Body A mounts a GitHub repository.**

```json
{
  "agent": { "type": "agent", "id": "agent_abc123", "version": 1 },
  "environment_id": "env_abc123",
  "async_tools": { "type": "enabled" },
  "title": "Code review session",
  "resources": [
    {
      "type": "github_repository",
      "url": "https://github.com/owner/repo",
      "mount_path": "/workspace/repo",
      "authorization_token": "ghp_...",
      "checkout": { "type": "branch", "name": "feature-branch" }
    }
  ]
}
```

**Body B limits spending.**

```json
{
  "agent": { "type": "agent", "id": "agent_abc123" },
  "environment_id": "env_abc123",
  "async_tools": { "type": "enabled" },
  "budget": {
    "type": "limit",
    "max_list_cost": { "amount": "2500", "currency": "USD" }
  }
}
```

**Shared fields.** Each body sends the same `environment_id` and enables `async_tools`.

**Agent reference.** A includes `"version": 1`, and B identifies the agent by `type` and `id` alone.

**Label.** A names itself through `title`. B has no `title` at all.

**Code access.** Only A has a `resources` array. Its `github_repository` entry supplies the repository `url`, the `mount_path` where the code appears, an `authorization_token` for GitHub, and a `checkout`. The `checkout` object picks the branch: `"type": "branch"` plus the branch `name`, here `feature-branch`.

**Spend limit.** Only B has a `budget`. It stops the session from spending beyond $25.00, since `amount` is an integer string in cents. A budget must be part of the create request, so a session created from A cannot be given one later.